On the data platform team at an insurer, Fatima uses Claude Code through Amazon Bedrock. Her AWS region is already recorded in the config files under `~/.aws`, yet she kept a line in her shell profile that exported the same region a second time just for Claude Code.

That duplicate became unnecessary with Claude Code 2.1.172 (June 10, 2026). The release made the Amazon Bedrock integration read the AWS region from `~/.aws` config files when the `AWS_REGION` environment variable isn't set, matching the precedence that the AWS SDK uses. The condition matters: the config files are the source of the region only when `AWS_REGION` is absent.

Fatima removes the export, starts Claude Code and runs:

```
/status
```

The status output shows where the region came from, so she can confirm that it was read from her `~/.aws` files.